David Corns, Chief Marketing Officer at Opendoor, gave his view of brand.ai in Anthropic's case study on the Claude-powered brand management platform. He said, "The Opendoor brand is our most valuable asset. With Brand.AI, we can quickly align partners with our brand standards while driving sharper insights, faster briefs, and stronger ideas." The case study presents his comment as an example of the brand alignment that the platform provides for established brands.